A Zero Data Retention arrangement, abbreviated ZDR, does not cover Agent Skills on Claude Platform. Agent Skills are folders of instructions, scripts, and resources that Claude uses in the Messages API through the code execution tool. The feature is not eligible for ZDR, so an organization with such an arrangement has its Skill definitions and its Skill execution data retained under Anthropic's standard data retention policy.